Sensors at a craft brewery log tank temperature and gravity into large data files. The brewer wants to ask which batches stalled, and the developer's prototype pastes rows into the prompt and then runs Claude's suggested scripts on a spare laptop.

Two betas launched on May 22, 2025 replaced both steps. The Files API let developers upload files and reference them in the Messages API and in the code execution tool. The code execution tool let Claude run Python code in a secure, sandboxed environment. The brewery app could upload a fermentation log through the Files API, reference it in a request, and let Claude analyze it with Python in the sandbox.

That first tool version was Python-only. On September 2, 2025, v2 launched in beta and replaced it with Bash command execution and direct file manipulation.